A developer at a language-learning startup keeps a shared calendar of dates when security sign-offs for the company's Claude organization run out. People type the dates in by hand and often forget.

The dates are available in the Compliance API's Activity Feed. Each `org_security_control_attestation_updated` activity describes a change to an attestation, the value saved for a control on the Security posture page. Its `review_date` field is the day on which the attestation is due to end, written as an ISO 8601 date and counted in UTC. The field is absent when the attestation was saved with no end date, and also when it was cleared.

```python
from datetime import date

def due(activity):
    value = activity.get("review_date")
    return date.fromisoformat(value) if value else None
```

This Python function returns `None` in both absent cases, so the calendar sync creates no entry. Entries should be marked as UTC days.